**VS Code extension changes in Claude Code 2.1.304**

The Claude Code VS Code extension changed how background sub-agents appear in version 2.1.304. Each shows as one status line under its Agent card instead of streaming every step into the chat, and the full transcript stays in `/tasks`. The release also added mod drawing in the chat panel for sessions on Amazon Bedrock, Google Vertex AI and Microsoft Foundry, behind an LLM gateway, or with telemetry turned off.